An archived workspace and a newly created replacement are what a Terraform user gets from one mistaken migration in the Anthropic Terraform provider, unless `deletion_protection` is on, in which case the plan fails instead. The mistake is to change only the type in the `resource` block, swapping `anthropic_workspace` for `anthropic_beta_workspace`. That edit alone never carries the existing workspace over to the new type.